**The Claude Cookbook summarization eval says only 3 of 45 tests failed but gives a 66% pass rate. Shouldn't that be over 90%? And which model won?**

The two numbers count different things. In the recorded Promptfoo run in "Summarization with Claude" (August 7, 2024), a single failed test was enough to mark the whole prompt result as a fail. That strict rule is why the pass rate is lower than the share of individual tests passed.

The run compared two older models, Claude 3.5 Sonnet and Claude 3 Haiku. Claude 3.5 Sonnet was named the best performer, with a 66% pass rate across all evals and 3 failed tests out of 45. These figures describe that recorded run only, not current Claude models.